# Worked Example: Reviewing a Draft Skill

Suppose an author has drafted a skill for a Claude Code plugin and reviews it against the skill-development skill from Anthropic's plugin-dev toolkit. The draft is a single `SKILL.md` of 8,000 words. Its YAML frontmatter has a `description` but no `name`, and its body points to `references/patterns.md`, which was never created.

**Structure.** The checklist requires `SKILL.md` to have valid YAML frontmatter with both `name` and `description`, a Markdown body that is present and substantial, and referenced files that actually exist. The draft fails twice, so the author adds `name` and creates the missing file.

**Length.** A body should be focused and lean: 1,500-2,000 words is ideal and the maximum is under 5,000. The best-practices summary also warns against exceeding 3,000 words without `references/`. The author moves detailed content there.

**Wording.** The body must use imperative/infinitive form and focus on what to do, not who should do it. The draft contains lines of the kind marked incorrect:

```
You can parse the frontmatter...
Claude should extract fields...
The user might validate values...
```

They are replaced with the approved form:

```
Parse the frontmatter using sed.
Extract fields with grep.
Validate values before use.
```

**Layout.** The draft began as a minimal skill, `SKILL.md` only, which suits simple knowledge with no complex resources. With `references/` and an `examples/` folder it becomes a standard skill, the layout recommended for most plugin skills with detailed documentation, and its examples must be complete and working. Adding `scripts/` would make it a complete skill, meant for complex domains with validation utilities, and each script would need to be executable and documented.